Ketryx MCP answers compliance questions across a user's toolchain, and its Claude marketplace listing names six systems in that toolchain: Jira, JAMA, GitHub, TestRail, Polarion, and Azure DevOps. The listing presents these as the tools over which a user gets instant, auditable answers once AI tools have direct access to the user's unified compliance data.